**Q: How does the tiered token-bucket limiter for authless MCP servers decide which bucket a request uses, and what does it send back when the bucket runs dry?**

In the pattern from the `build-mcp-app` abuse-protection reference in Anthropic's `mcp-server-dev` plugin, the server matches `req.ip` against Anthropic's egress CIDR ranges (`160.79.104.0/21`, `153.61.216.0/21` and `2607:6bc0::/48`). It then picks a bucket: `"anthropic"`, the shared pool for those ranges, or `"ip:<addr>"`, a bucket for that single address. When the chosen bucket is exhausted, the server returns HTTP 429 with a `Retry-After` header. The match depends on `req.ip`, which honours `X-Forwarded-For` only when `app.set('trust proxy', N)` is set, so that setting has to match your topology.